A payments company's internal tool uses Claude Opus 5.5 to write database migration scripts. Reviewers approve nearly all of them, but finance has flagged the spend, and nobody wants to move to another model.

The effort setting on the Claude Platform handles this case. It gives up some intelligence in return for latency and cost savings inside one model, so the team stays on Claude Opus 5.5 and lowers the level from `medium`, that model's default, to `low`. Anthropic's advice when costs are too high and quality is fine is to try lower effort on the current model.

Effort is a tradeoff, so the team should check pass rates afterward. On Anthropic's internal benchmark of 134 repository coding tasks (Claude Managed Agents, October 21 to 23, 2026), Claude Opus 5.5 alone passed 72.1% of attempts at $4.78 USD each at `medium`, and 63.0% at $1.84 USD at `low`.